Step 2, Discovery, is the core analysis of the tres-rollup-rules skill in the TRES Finance plugin for Claude Code. The skill proposes rollup rules, which consolidate repetitive sub-transactions into one entry per interval. In this step, aggregation queries find the (wallet, asset, direction) groups with the most repetitive volume. The analysis then drills into discriminating filters, the optional filters such as methodIds or subtxType that narrow what a rule claims.